# A sign-in server that only sometimes says when tokens expire

A toy manufacturer's Rust catalogue tool reaches Claude through a company gateway. The test sign-in server returns OAuth tokens with no lifetime, while the production one includes it. The developer needs one piece of code for both.

In the Anthropic Rust SDK (in beta), the client builder's `credentials()` method takes an async function that fetches a token. The closure wraps the token's secret in `AccessToken`, imported from `anthropic::credentials`, and attaches a lifetime only when one exists:

```rust
use anthropic::{ClientBuilder, credentials::AccessToken};

let client = ClientBuilder::from_env()
    .base_url("https://gateway.example.com")
    .credentials(async move || {
        let request = oauth.exchange_client_credentials();
        let token = request.request_async(&http).await?;
        let access_token = AccessToken::new(token.access_token().secret());
        anyhow::Ok(match token.expires_in() {
            Some(lifetime) => access_token.expires_in(lifetime),
            None => access_token,
        })
    })
    .build()?;
```

`oauth` is an `oauth2` crate client and `http` a `reqwest` client with redirects disabled. The `None` arm returns the token unchanged, and `anyhow::Ok` wraps either result.